**Looking things up with nothing on the allowlist**

A product manager, Amara, wants Claude to research competitor announcements from her team's Slack channel. The admin hasn't listed any outside websites for that channel, so she assumes she must file a request and wait.

She can ask right away. Claude Tag can search the web from a channel without any Domains entry. Web search is Anthropic's built-in web search tool, which runs on Anthropic's servers and isn't code running in the channel's sandbox, the isolated working environment built for the thread. Search requests travel to Anthropic the same way the session's model traffic already does, so the sandbox sends nothing new. The rules of Agent Proxy, the boundary that checks the sandbox's outbound requests, don't apply to web search.

One limit remains: opening a URL is a fetch from the sandbox, and that host has to be allowed.